**Deciding whether a Claude Academy course is finished**

Code that counts course completions should count an enrollment only when its progress type is `completed`, and should handle any value it does not know as unfinished. The value to compare lives inside an object such as `{"type": "enrolled"}`, so the check reads `status.type`, because `status` itself is not a string. This is the `status` field of an Academy Enrollment from the Claude API's List Academy Enrollments endpoint. Access takes a `read:academy` Admin API key in a Claude Enterprise organization without HIPAA readiness enabled, and Claude Platform (Claude Console) organizations are not supported.